# Questions from an Angular team about the Zoom Video SDK UI Toolkit

**Can we see the pre-built video chat UI before installing it?**
Yes, there are two hosted demos. Open https://videosdk.dev/uitoolkit-no-sab/ for the one that runs without SharedArrayBuffer, or https://videosdk.dev/uitoolkit/ for the one that runs with it.

**Where does the stylesheet go in our project?**
It belongs in `angular.json`, as an entry in the `"styles"` array. The partner-built Zoom plugin's reference gives this path:

```json
"styles": [
  "node_modules/@zoom/videosdk-ui-toolkit/dist/videosdk-zoom-ui-toolkit.css"
]
```

**Our mobile app is written in Flutter. Can it use the toolkit too?**
No. Neither Flutter nor React Native has a UI Toolkit, so those apps pair the SDK with a custom UI. Native apps are covered, iOS through zoom/videosdk-zoom-ui-toolkit-ios and Android through zoom/videosdk-uitoolkit-android-sample, alongside the web package `@zoom/videosdk-zoom-ui-toolkit`.

**Do breakout rooms or invitation links need a paid plan?**
They do not. The breakout rooms button (`subsession`) and invite via link (`invite`) are both listed without that requirement. The same holds for `theme` (theme color selection), `feedback` (a session feedback form), `troubleshoot` (Zoom Probe SDK troubleshooting) and `playback` (media file playback).

**Can our code show or hide parts of the interface?**
It can clear all of them with `uitoolkit.hideAllComponents()`, or address one at a time by passing a container to a paired method. The controls use `showControlsComponent` and `hideControlsComponent`, chat uses `showChatComponent` and `hideChatComponent`, the users component has `showUsersComponent` and `hideUsersComponent`, and settings has `showSettingsComponent` and `hideSettingsComponent`.

```javascript
uitoolkit.hideAllComponents();
uitoolkit.showChatComponent(container);
```